**Our MCP connector is Approved, but I can't find it in the Claude directory. Also, I spotted a typo in the listing. Can I fix it quickly before it appears?**

An MCP connector with the status **Approved** isn't in the Claude directory yet. Anthropic has approved the listing, and it goes live when someone who can edit the listing selects **Publish** in the developer portal at claude.ai/directory/manage. Until one of you does that, it stays out of the directory.

Think before fixing the typo first. If you edit the listing before you publish, it returns to draft for another review. After publishing, you can submit an edit, and the live listing stays until that edit is approved.